**What makes a scoped rule show up in a session**

A data engineer named Tomasz wrote SQL style guidance that should apply only to migration files. He starts a session, asks a general question about the repository, and sees no sign that Claude knows the guidance. He wonders whether he has to paste it in himself.

He doesn't. His file is a path-scoped rule in Claude Code, meaning a markdown file in `.claude/rules/` whose frontmatter has a `paths` field with glob patterns. Claude Code brings such a rule into context when Claude uses the Read, Write, or Edit tool on a file that matches. Viewing a matching file through a Bash command that counts as a read also triggers it, for example `cat` or `head` run on a single file. When Tomasz asks Claude to open or edit one of the migrations, the SQL guidance loads at that point.